An architect's project-board app lives inside Zoom, and its layout should adapt in three moments: when she shows it to clients, when she pulls it into its own window, and when a call begins while it is open in the main client.

The Zoom Apps SDK has an app event for each moment, listed in the zoom-apps-sdk skill of the partner-built Zoom plugin. `onShareApp` fires when app sharing status changes and provides `isShared`. `onAppPopout` fires when the app pops out to a separate window or back and provides `isPopout`. `onRunningContextChange` fires when the running context changes, such as a meeting starting while in the main client, and provides `runningContext`.

```javascript
zoomSdk.addEventListener('onShareApp', (event) => {
  const { isShared } = event;
});
zoomSdk.addEventListener('onAppPopout', (event) => {
  const { isPopout } = event;
});
zoomSdk.addEventListener('onRunningContextChange', (event) => {
  const { runningContext } = event;
});
```

All three must appear in `capabilities`, with listeners registered after `zoomSdk.config()` succeeds.